**I get pulled into calls constantly. If I stop halfway through legal-builder-hub's setup, do I lose my answers?**

Not if you pause it. Say "pause", "stop" or "let me come back to this", and the `legal-builder-hub` cold-start-interview skill tells Claude to write a partial configuration to `~/.claude/plugins/config/claude-for-legal/legal-builder-hub/CLAUDE.md`. Unanswered fields get `[PENDING]` markers, which are distinct from `[PLACEHOLDER]`, and this comment goes at the top:

```
<!-- SETUP PAUSED AT: [section name] — run /legal-builder-hub:cold-start-interview to resume -->
```

When you run `/legal-builder-hub:cold-start-interview` again, Claude is to tell you where you paused, confirm that your earlier answers are saved, and offer to pick up from there or start over. Questions you already answered are not to be asked again.